Lena, a site reliability engineer, opens her Claude Code usage report and is surprised that the largest line belongs to none of her repositories. The Receipts plugin explains this through how its by-project table labels work. Sessions that touched no files at all, such as web searches, chat tools and dashboards, are grouped as *Research & investigation (no project)*. The Receipts README says that for a lot of people this is the biggest row, so Lena's result is a common one. She also notices a row named after a scratch folder: work done outside a repo is named for its directory. Every row shows sessions, active days and that project's share of her usage.